# Verification Habits in the Legal-Clinic Onboarding Skill

Anthropic's claude-for-legal repository includes a plugin called legal-clinic, built for law school clinics, where supervised students provide free legal services to people who can't afford representation. New students meet the plugin through `/ramp`, a semester onboarding skill. Part 4 of its walkthrough is allotted 2 minutes and concerns verification habits. Five are listed: treating outputs as starting points, verifying citations, checking jurisdiction-specific details, handling uncertainty flags, and a reminder about supervision.

The first habit applies to everything the plugin produces. The skill states it in bold, "Every output is a starting point," and adds a test: "If it went to a client or a court without you reading it critically, something went wrong." A case summary, a first draft and a client letter all need the student's critical reading before they leave the clinic.

Jurisdiction receives its own habit because the plugin's knowledge of place is partial. The clinic's state is known from setup, which the professor performs with `/cold-start-interview`. Local court quirks change, however, so students are taught to double-check jurisdiction-specific details against the current local rules.

Last in the list is a supervision reminder, and its wording is not fixed in advance. The skill draws it from the supervision style recorded in the clinic's configuration file:

```
~/.claude/plugins/config/claude-for-legal/legal-clinic/CLAUDE.md
```

The reminder tells the student what gets reviewed before it goes out and how that review happens. In one clinic that may mean placing work in a review queue, while in another it may mean checking with a named professor.